**Q:** What spec does the KMS key need for CMEK on Claude Platform on AWS? I'm reviewing a colleague's draft, which proposes an asymmetric key.

**A:** Send the draft back, because the key type should be symmetric. An AWS KMS key used as a customer-managed encryption key (CMEK) on Claude Platform on AWS should match this list:

- **Key type:** Symmetric
- **Key usage:** Encrypt and decrypt
- **Key material origin:** KMS
- **Regionality:** Single-Region key

The last two sit under **Advanced options** in the KMS console's Create key wizard. Location matters as well. Create the key in the AWS account that hosts your organization, and in the same region as the workspace it will be attached to. Anthropic rejects multi-Region keys when the key is added.